**A recommendation with no tool calls: still worth a consult?**

*A user asks my agent how risky a schema migration plan is. Nothing gets edited. Does it just answer?*

Under Anthropic's Haiku coding prompt (for Claude Haiku 4.5) or Opus checkpoint prompt for the advisor tool (beta), it calls the advisor, the stronger model, before answering. Both prompts cover design, architecture, and risk questions where no file is touched: if the reply would be analysis or a recommendation with no other tool calls, that judgment is exactly where a second opinion is highest-value. They differ in one exception that only the Opus text includes:

```text
(This does not apply to simple factual lookups or arithmetic; those you answer directly.)
```

The Opus prompt is meant only for executors observed under-calling the advisor.